`anthropic_organization_user`, a data source in the Anthropic Terraform provider, exposes five read-only attributes, all of type String. `added_at` records when the User joined the Organization, `email` is the User's email, `id` is the User's ID, `name` is the User's name, and `role` is the User's organization role. The provider is in public beta, so breaking changes are possible.

```hcl
output "user_name" {
  value = data.anthropic_organization_user.example.name
}
```